**`ttl` is optional in a Claude `cache_control` object**

`ttl`, short for time-to-live, is an optional key of the `cache_control` object that configures prompt caching in the Claude API. Omit it and the cache entry uses the default of 5 minutes. Supply the string `"1h"` and the lifetime becomes one hour. Adding `ttl` leaves `type` alone, which remains `"ephemeral"` either way. Here are both values as Python dictionaries for a content block's `cache_control`:

```python
five_minutes = {"type": "ephemeral"}           # default TTL
one_hour = {"type": "ephemeral", "ttl": "1h"}  # 1 hour TTL
```